**Managed identity for a gateway hosted on Azure**

A Claude apps gateway running on ACI or App Service can authenticate to Microsoft Foundry once managed identity, system-assigned or user-assigned, is enabled on that resource. AKS takes different preparation: a User-Assigned Managed Identity is federated with the cluster's OIDC issuer and bound to the gateway's service account, after which `WorkloadIdentityCredential` supplies it. On all three platforms the `foundry` upstream in `gateway.yaml` uses the same line:

```yaml
    auth: { use_azure_ad: true }
```